A technical reviewer at an events company is checking a colleague's Zoom design before the build starts. The proposal hands the nightly backend jobs entirely to an AI agent's tools, and she suspects a mistake. The routing guardrails in "APIs vs MCP Routing," a guide in the partner-built Zoom plugin in Anthropic's knowledge-work-plugins repository, give her three rules:

- Do not route deterministic backend automation to MCP only.
- Do not route AI-agent tool discovery tasks to REST only.
- Prefer hybrid routing when both deterministic backend operations and AI-driven interactions are required.

The guide rates Zoom APIs best for deterministic system integrations and Zoom MCP, where an agent chooses tools according to context, best for AI-driven workflows. The proposal breaks the first rule. The nightly jobs belong with the `zoom-rest-api` skill, joined by `zoom-mcp` if AI-driven interactions are also required.